**Keeping a client's view of an MCP server current**

What a client believes a server can do should match what the server currently offers. In the Model Context Protocol (MCP), that match can slip when new functionality becomes available, when existing tools are modified, or when tools become temporarily unavailable. A message from the server that signals the change prompts the client to refresh its picture of the available capabilities. This consistency benefit comes from MCP notifications, which under protocol version 2026-07-28 are opt-in and are not guaranteed to arrive, so polling remains a recommended companion.